**First week on Claude Platform on AWS. How do usage tiers work, and which one am I on?**

New organizations are placed on the Start tier. A usage tier is a fixed step that pairs a set of rate limits with a monthly spend cap, so a move to a higher tier lifts both at once.

You can get to a higher tier in two ways. It can happen automatically as your organization builds a history of paid AWS Marketplace invoices. You can also ask for it, either through **Request higher limits** on the Claude Console **Rate limits** page (Admin role; unavailable with HIPAA readiness, Zero Data Retention, or customer-managed encryption keys) or through your Anthropic account representative or Anthropic support.